**Six jobs, six custom tools in the Claude Cookbook fraud review agent**

Reviewing a flagged payment in the Claude Cookbook's MongoDB Atlas example for Claude Managed Agents takes six abilities, and each one is a custom tool. Checking the signed payment authorization is `verify_mandates`. Loading the record is `get_transaction`. Finding decided precedents is `hybrid_search_similar_frauds`, and tracing money between accounts is `detect_fraud_ring`. Saving the verdict is `record_decision`, while handing a risky case to a person is `escalate`. All six definitions sit together in one Python list named `TOOLS`.